Trying to shape the guidance that a board game rulebook agent receives, a developer spots a short-lived thread named `anthropic.advisor`. She creates her own agent under that exact name and lists it among the helpers, hoping it will take over the role. The request fails with a 400.

In Claude Managed Agents (beta), an advisor is a model that the primary thread consults mid-turn, enabled through the `advisor` member of the `multiagent` block. The platform spawns a thread named `anthropic.advisor` for each consultation, and that thread terminates itself when the consultation is done. Enabling an advisor reserves the name, so listing an agent literally called `anthropic.advisor` is rejected.

Her custom agent needs a different name, such as `rules-reviewer`, and will then be an ordinary roster agent. The advisor stays as configured, through `type` and `model` only, and its threads need no creating or closing by her code.